One instruction from a safety manager can set off a complex task with many steps, which Claude carries through from start to finish. The same workflow can then be kept as an agent that stays running, notices when a scenario recurs and launches the workflow again. This end-to-end agentic workflow is what Anthropic's case study on the construction and mining safety company Presien singles out as the biggest leap.